Three hours into a Claude Code session, Amara needs an error message that appeared near the start. She remembers that it contained the word "timeout". Scrolling upward through hundreds of lines has not turned it up, and she is about to copy the whole terminal into a text editor to search there.

Claude Code 2.1.83, released March 25, 2026, added transcript search, which looks for text inside transcript mode, the view of the session's transcript that opens with `Ctrl+O`.

Her steps are short:

1. Press `Ctrl+O` to enter transcript mode.
2. Press `/` and type `timeout`.
3. Press `n` or `N` to step through the matches.

The `/` search key applies in transcript mode, so `Ctrl+O` comes first.